**Q: Our library wraps Claude across several clouds. On which platforms must it force PDFs into base64?**

Three platforms accept base64 sources only for Claude's PDF support:

- Amazon Bedrock
- Amazon Bedrock (bedrock-runtime)
- Claude Models on Google Cloud (Google managed)

A base64 source means the encoded PDF sits in the request itself, inside the `document` block. In Python, with `pdf_data` holding the base64 string, the block is:

```python
{
    "type": "document",
    "source": {
        "type": "base64",
        "media_type": "application/pdf",
        "data": pdf_data,
    },
}
```

Match on the full platform name. Claude Platform on AWS and Claude Models on Google Cloud (Anthropic managed) look similar to the names above but don't carry the base64-only restriction. Microsoft Foundry has a different condition: `file_id` sources need a Hosted on Anthropic deployment.